**Q: Where does `/claim-chart` (litigation-legal plugin, anthropics/claude-for-legal) read its config, and where do charts get saved?**

It loads your role, work-product header, decision posture and document storage from this file:

```
~/.claude/plugins/config/claude-for-legal/litigation-legal/CLAUDE.md
```

The save location depends on whether a matter is active. With an active matter, outputs go to that matter's folder:

```
~/.claude/plugins/config/claude-for-legal/litigation-legal/matters/<matter-slug>/claim-charts/
```

In that case the skill also appends a one-line entry to `history.md`. With no active matter, the chart is written to the practice-level `claim-charts/` folder instead. The `history.md` entry applies only when a matter is active.